A Compliance API 400 Bad Request ordinarily answers a request whose syntax was valid but which carried a parameter or header that the server rejected, or which came from an organization without the API enabled. Correct whatever the message names, then resend. Read `error.details.error_code` too, since two values change the handling:

- `transcript_page_read_limit_exceeded`: do not resend the same request.
- `api_key_not_restricted_to_organization`: create a new key.